# Code review: moving an MCP server to revision 2026-07-28

The pull request updates a Streamable HTTP server to Model Context Protocol (MCP) specification revision 2026-07-28. Its routing summary reads:

```text
methods:        tools/list, ping, logging/setLevel, tasks/result, tasks/list
tools/list:     contents chosen by the Mcp-Session-Id header
cancellation:   only on notifications/cancelled
```

**Blocking: `server/discover` is missing.** Servers MUST implement this RPC, added in the revision (SEP-2575), to advertise supported protocol versions, capabilities and identity. Calling it is optional for clients, which MAY use it first for version selection or as a backward-compatibility probe on STDIO.

**Blocking: `tools/list` keys on `Mcp-Session-Id`.** The header and protocol-level sessions were removed from Streamable HTTP (SEP-2567). The results of `tools/list`, like those of `resources/list` and `prompts/list`, no longer vary per connection.

**Remove `ping` and `logging/setLevel`.** Both were dropped, as was `notifications/roots/list_changed`. Read the level from `io.modelcontextprotocol/logLevel` in each request's `_meta`. Where a request omits that field, the server MUST NOT send `notifications/message` for it.

**Rework the task methods.** Tasks now live in the `io.modelcontextprotocol/tasks` extension (SEP-2663). Its redesign replaced the blocking `tasks/result` with polling through `tasks/get`, added `tasks/update` for client-to-server input, and deleted `tasks/list`.

**Blocking: cancellation waits for the wrong signal.** On Streamable HTTP, a client cancels a request by closing the SSE (Server-Sent Events) response stream. The server MUST treat that disconnect as cancellation, and no `notifications/cancelled` message is required or expected (SEP-2575).